**Changing an MCP list while clients still hold a fresh copy**

An MCP (Model Context Protocol) server is allowed to alter its tools, prompts or resources even while clients consider their cached lists fresh. If it has advertised `listChanged` in its capabilities, it SHOULD announce the change with the matching notification, for example `notifications/prompts/list_changed` for prompts. The early change is permitted because the millisecond time-to-live on those results, the `ttlMs` field from SEP-2549 (created 2026-04-09, status Final), only estimates freshness and does not bind the server. SEP-2549 is a historical record of the design as accepted.